**Long thinking leaves less room for the answer**

Tokens that Claude spends thinking are unavailable for its text answer, because both draw on a single limit that Claude never writes beyond. That limit is `max_tokens` in the Claude API. Every request in a tool loop brings its own. A usage report that seems to break the rule usually has a simple explanation: server tools can trigger several model calls inside one request, so `usage.output_tokens` may be the larger number.